**Q:** On a big codebase, what worries me is a model losing track of details in all that context. What did Anthropic's Sourcegraph case study say about that for Cody?

**A:** It pointed to Claude 3 Opus. The case study described that model as having near-perfect recall accuracy, and said this let Cody, Sourcegraph's AI coding assistant, give developers even better results. The stated reason was that, with Claude 3 Opus, Cody could understand large amounts of code context without missing key information. The claim comes from Anthropic's case study and was made about Claude 3 Opus specifically, in a discussion of Cody's chat and custom command features.